**Which Python PDF libraries are BSD, MIT or Apache/BSD?**

Going by the "License Information" list in the advanced reference of Anthropic's PDF skill (`skills/pdf/REFERENCE.md`, anthropics/skills on GitHub), three license labels cover four Python libraries. The BSD License applies to two of them, namely pypdf and reportlab. The MIT License is the one given for pdfplumber. The combined label "Apache/BSD License" belongs to pypdfium2, the only entry in the list whose label names two licenses.